# Code Review: Event Handling for a Managed Agent Session (Python SDK)

The pull request drives a managed agent, an agent loop hosted on Anthropic's infrastructure, through the Python SDK's `client.beta` namespace. `client` is an `anthropic.Anthropic()` instance, and `session` is a single run created earlier.

```python
kickoff = {
    "type": "user.message",
    "content": [{"type": "text", "text": "Create a file and count its lines."}],
}

client.beta.sessions.events.send(session_id=session.id, events=[kickoff])

with client.beta.sessions.events.stream(session_id=session.id) as stream:
    for event in stream:
        if event.type == "session.status_idle":
            print("Finished")
            break
```

**Comment 1: the order is reversed.** Anything that occurs before a stream opens is not delivered on it, so this code can miss the start of the run. Move `send` inside the `with` block. Passing a list to the plural `events` parameter is correct.

**Comment 2: idle is not proof of completion.** `session.status_idle` says only that the agent has stopped and is waiting for input. The reason is in `event.stop_reason.type`. A value of `end_turn` means that the agent finished its turn or that you interrupted it, while `requires_action` means that a tool call is waiting on an answer from you.

**Comment 3: progress is discarded.** Two more event types are worth handling. `agent.message` holds Claude's text in `event.content` blocks whose type is `text`, and `agent.tool_use` gives the selected tool in `event.name`.

Suggested revision:

```python
with client.beta.sessions.events.stream(session_id=session.id) as stream:
    client.beta.sessions.events.send(session_id=session.id, events=[kickoff])
    for event in stream:
        if event.type == "agent.message":
            for block in event.content:
                if block.type == "text":
                    print(block.text, end="", flush=True)
        elif event.type == "agent.tool_use":
            print(f"\n[tool] {event.name}")
        elif event.type == "session.status_idle":
            if event.stop_reason.type == "end_turn":
                print("\nTurn ended")
            elif event.stop_reason.type == "requires_action":
                print("\nA tool call needs an answer")
            break
```

The `requires_action` branch only reports the state, so the app still has to supply the answer.